**Our Claude agent runs tool after tool and users stare at a spinner. Can we show what it's up to without displaying its reasoning?**

Yes, use progress updates. On the Claude API, these are brief notes that Claude writes between tool calls, covering what it found and what it will do next. Display each one as a status line in your interface while the tool work continues.

Showing them doesn't require revealing thinking, the reasoning Claude does before answering. That reasoning can stay hidden, as it is by default, and users still get a running account of the task. This fits long agent tasks where people otherwise can't tell what is happening.